**Running an MCP server without session IDs: which SDKs allowed it**

A developer who wanted a Model Context Protocol (MCP) server that issued no session IDs could already get that behavior from nearly all of the official SDKs at the time SEP-2567 was written. PHP was the one exception. The other official SDKs could simply skip generating the identifier, and this behavior is called stateless mode. SEP-2567, the Final proposal created on 2026-03-11 that removes protocol-level sessions from MCP, pointed to this existing mode as its reference implementation.